Marcus builds marketing sites and set a brand color as a variable on his Claude Code cloud environment, writing `BRAND_COLOR=#1a73e8`. In the session the color is missing.

The cause is the format. Variables on a cloud environment follow `.env` rules, with one `KEY=value` pair on each line. In an unquoted value, `#` begins a comment, and everything after it on that line is dropped. Wrapping the value in quotes fixes it:

```text
NODE_ENV=development
BRAND_COLOR="#1a73e8"
```

A matching pair of quotes is not included in the value, so his site receives the bare color code. The same quoting is needed for a value that runs over multiple lines. A plain value such as `development` works without any quotes.